Windsurf, the AI coding company that uses Claude, envisions a future in which AI amplifies developers rather than replacing them. Anshul Ramachandran of Windsurf made a prediction along those lines in Anthropic's case study on the company: "AI won't reduce the number of developers. It will create more, working in partnership with AI to build bigger things faster."